**Where did the units go?**

Hana, a site reliability engineer, moved her team's Claude Code monitoring to Prometheus scraping alone. Afterward she noticed that the cost, token, and active-time series no longer said dollars, tokens, or seconds, and she wondered whether her queries needed rewriting.

This is intended behavior in Claude Code's OpenTelemetry export. Her setting lists a single exporter:

```bash
export OTEL_METRICS_EXPORTER=prometheus
```

When `prometheus` is the only entry in `OTEL_METRICS_EXPORTER`, Claude Code leaves out the `USD`, `tokens`, and `s` units so that the scrape remains valid Prometheus text format. The metric names do not change. The affected metrics are `claude_code.cost.usage`, `claude_code.token.usage`, and `claude_code.active_time.total`; count metrics have no unit to begin with.

A configuration that combines exporters keeps the units:

```bash
export OTEL_METRICS_EXPORTER=otlp,prometheus
```